**`previews.clear()` on `span.model_request_end`**

`previews.clear()` is how a Python preview loop for Claude Managed Agents (beta) responds to `span.model_request_end`. That span event means no further deltas are coming, so any entry left in the `previews` snapshot map belongs to a preview whose buffered `agent.message` never arrived, and it gets closed. Leaving the loop is a separate step: a reader of the session-level stream breaks on `session.status_idle`.

```python
for event in stream:
    match event.type:
        case "span.model_request_end":
            for event_id in previews:
                print(f"closing preview for {event_id}")
            previews.clear()
        case "session.status_idle":
            break
```